# Checklist: comparing two hillclimb reports from the same project

Two copies of `report.html` from hillclimb eval reporting (state schema v2) can differ for reasons unrelated to the scores. Work through these checks before concluding that results changed.

1. **Compare provenance.** If the optional `source` object was populated, each report shows it as a grey header bar. Look at `path` (the relative path of the data directory), `n_files` and `generated_at` (ISO 8601). `content_sha` is a sha256 over sorted (relpath, file-sha) pairs, so it reflects both the file paths and the file contents.

2. **Expect the narrative to differ between rounds.** `summary.narrative` is a model-authored executive summary in markdown. It is rewritten each round and finalized as a 4-part summary, so wording from an early round will not match the final text. For a direct comparison of the pick, use `summary.best_variant`, which holds a variant id.

3. **Account for the string table when diffing raw HTML.** The data embedded in `report.html` may include `strtab`, a map from keys to strings. Strings of at least 1 KB that repeat across transcripts are stored there once, and each occurrence becomes `"\u0001S:<key>"`. Those markers are references rather than corruption, and `hc-adapt.js` resolves them at load. `state.json` never contains `strtab`.

4. **Don't compare long tool payloads from the embed.** Any tool payload larger than 24 KB is clipped in the `report.html` embed and carries a pointer to the trace file. Two payloads that look identical up to the clip may diverge afterward, so follow the pointer and compare the trace files.